After an upgrade, a tutoring app's follow-up questions go nowhere. The TypeScript client starts its tool-handling loop on an existing Claude Managed Agents session, the loop exits immediately, and only then does the student's question get sent.

The cause is ordering. The app switched to the Managed Agents reference custom tool loop (`@anthropic-ai/sdk` 1.19.0 or later), Anthropic's example client for tools that the developer's code runs. On start, that loop reads the session history and ends at once if the last turn there is over. With no new message sent, the last turn is the finished previous one.

Send the `user.message` event with `client.beta.sessions.events.send` first, then start the loop. The developer's old habit came from the simple streaming loop, where the order is reversed: open the stream with `client.beta.sessions.events.stream(session.id)` before sending the `user.message`.